**Q: I already have an Admin API key for our organization. That should cover at least the read-only calls for a workspace's service accounts in the Claude API, shouldn't it?**

It won't. Admin API keys are not accepted by any of the five workspace service account endpoints: List Service Account Workspace Members, plus Create, Get, Update and Delete Service Account Workspace Member. The two GET endpoints follow the same rule as the POST and DELETE ones. Each requires an OAuth access token with the `org:admin` scope, which you can get in two ways. One is to log in with that scope:

```
ant auth login --scope org:admin
```

The other is a workload identity federation (WIF) rule. Anthropic's documentation covers WIF in a guide titled "Manage WIF with the Admin API".